**Q: My matter is in a US court, so PD 57AC isn't my problem. That means the litigation-legal deposition-prep skill sees nothing wrong with ghostwriting a declaration in the declarant's voice, correct?**

Only the first half holds. PD 57AC, which requires trial witness statements to be in the witness's own words, concerns England & Wales, and the deposition-prep skill in Anthropic's litigation-legal plugin notes that US depositions, declarations and affidavits follow different rules. It adds, however, that the same discipline applies to them. The skill's view is that a declaration written in the declarant's voice, which the declarant didn't actually write, "is a credibility problem at best."